A listener that starts only when an option is set still counts as a way into a program. It is listed next to the other network listeners and their message handlers, the IPC endpoints, the inputs handled automatically as they arrive, and, where the target is client or agent software, the code that executes on receipt while the victim does nothing. Claude compiles this list of entry points in step 1 of the Early Reachability Audit, part of Anthropic's Claude Security plugin for Claude Code.